**What is this "prefix check" on Claude Fable 5.2, and does it affect me if I use the Claude Agent SDK?**

On Claude Fable 5.2, each `thinking` block is valid only against what came before it: the `system` prompt, `tools`, and earlier messages. The prefix check enforces this. If any of those changed and a request sends the block back, the check fails and the request gets a 400 error. Retrying the same request body doesn't clear it.

If the Claude Agent SDK manages your conversation history, nothing changes for you. The same holds when Claude Code, claude.ai, or Claude Managed Agents manages it. The check matters for code that builds the `messages` array itself and edits earlier content.